Moving a Python project from `anthropic` 0.x to `anthropic` 1.x involves changes such as the timeout class. The 1.x form is the first name below, and the second is the one it should not use:

```
anthropic.Timeout
httpx.Timeout
```

Claude Code gained a command for this migration in version 2.1.239, when its `claude-api` skill also had its Python reference revised for 1.x. The command is `/claude-api upgrade`.